At a landscape design studio on a Team plan, office manager Dana notices something odd. On her personal Pro account, talking with Claude and handing it tasks now happen in one combined place. On her work account, they are still two separate choices, and she wonders whether something is broken.

What she sees at home is the new Claude experience, which combines chat and Claude Cowork. It is rolling out to Pro, Max, and Ultra plans. Team and Enterprise plans work differently: the new experience is available where **Chat and Cowork unified** is turned on. An organization that hasn't turned it on keeps chat and Cowork as separate options, which explains Dana's work account. To get the combined experience at the studio, she can ask an owner about turning on **Chat and Cowork unified** for the organization.